**Worked example: the token count of a one-shot image prompt for Claude on Amazon Bedrock**

A developer wants Claude to count the marbles in a photo and chooses one-shot prompting. In vision work, that means supplying an example image together with its correct analysis and then asking about the target image. The Claude Academy course "Claude with Amazon Bedrock" demonstrates the technique: Claude saw a photo labeled as 11 marbles, then the target photo, and correctly reported 12.

The technique needs two pictures. A single user message can carry both, because adding more image parts (the message parts that hold images) sends more images, and Claude can answer questions that depend on several visual inputs.

How many tokens do the two pictures count as? The course gives this formula, in which each quotient is rounded up:

```
tokens = ⌈width / 28⌉ × ⌈height / 28⌉
```

Suppose the example photo is 800px wide and 600px high, and the target photo is 1024px by 768px.

| Image | ⌈width / 28⌉ | ⌈height / 28⌉ | Tokens |
|---|---|---|---|
| Example, 800 × 600 | 29 | 22 | 638 |
| Target, 1024 × 768 | 37 | 28 | 1,036 |

Together the images count as 1,674 tokens. Rounding up matters at the boundaries: a 560 × 280 image counts as 20 × 10 = 200 tokens, while one extra pixel of width makes it 21 × 10 = 210.

Both photos fall well under the course's 8000px cap on height and width. Each file must also stay within 3.75MB, and any further examples added for a multi-shot prompt count toward the limit of 20 images per request.